**Comparison: how the Senior Digital Skills Class plugin and its skill describe their topics**

The Claude marketplace page for Senior Digital Skills Class, a plugin by Lex from SigmaStudioz, describes its subject matter twice. The first description summarizes the plugin as a whole. The second appears under "What's included," which shows a single component, labeled as a skill and named `senior-digital-skills`.

Both descriptions open with the same words: "Plan, fund, run and measure a hands-on digital-skills class for older adults." They differ slightly in how they name the class topics.

| Plugin summary | `senior-digital-skills` summary |
|---|---|
| phone basics | phone basics |
| QR menus | QR-code menus |
| parking and transit apps | parking and transit apps |
| wallet passes | wallet passes and tickets |
| store app deals | store and restaurant apps |
| video calls | video calls |
| photos | not in the visible text |
| scam safety | not in the visible text |

Three entries match word for word: phone basics, parking and transit apps, and video calls. Three others are phrased differently. The skill summary spells out "QR-code menus," adds tickets alongside wallet passes, and speaks of store and restaurant apps where the plugin summary mentions store app deals.

Photos and scam safety appear only in the plugin summary. The skill's summary is cut off with an ellipsis after "video calls," so its displayed list of six topics is partial, while the plugin summary gives eight.